`context_token_threshold` in `compaction_control` tells the Anthropic Python SDK's `tool_runner` (SDK 0.74.1 or later) how many tokens may be used before history is compacted into a summary. It should not be set too low, because the summary itself could exceed the threshold and trigger another compaction. The Claude Cookbook dated November 24, 2025 used this value for demonstration purposes:

```python
compaction_control={"enabled": True, "context_token_threshold": 5000}
```

In practice, developers should experiment with different settings to find what works for their own workflow. For Opus 4.6, the cookbook's recommendation is server-side compaction rather than this SDK feature.